# Converting headerless media files

A raw capture is a file of media data with no header to describe it. The `zoom-meeting-sdk-windows` skill, found in the partner-built Zoom plugin of anthropics/knowledge-work-plugins, notes that the YUV video and PCM audio files captured with the Zoom Meeting SDK for Windows are of this kind. Whoever plays or converts them with ffplay or ffmpeg has to state the format explicitly. In the skill's ffmpeg commands, the format flags stand before the `-i` that names the input.

Audio is the shortest case. A PCM file can be played with ffplay, and ffmpeg writes it out as WAV under the same description:

```cmd
ffplay -f s16le -ar 32000 -ac 1 audio.pcm
ffmpeg -f s16le -ar 32000 -ac 1 -i audio.pcm output.wav
```

Video on its own becomes an MP4 with the following command, in which 1280x720 is an example frame size:

```cmd
ffmpeg -video_size 1280x720 -pixel_format yuv420p -f rawvideo -i output.yuv -c:v libx264 output.mp4
```

Combining the two builds on both commands. Since neither file describes itself, each input keeps its full description. The video input comes first, the audio input second, and the output options `-c:v libx264 -c:a aac -shortest output.mp4` close the command:

```cmd
ffmpeg -video_size 1280x720 -pixel_format yuv420p -f rawvideo -i output.yuv ^
       -f s16le -ar 32000 -ac 1 -i audio.pcm ^
       -c:v libx264 -c:a aac -shortest output.mp4
```

Compared with the video-only conversion, the combined command adds the audio input along with `-c:a aac` and `-shortest`.